**I'm syncing a Google Drive to a local index and I just list every file again on each run. Is there a better way?**

Yes, use the changes feed. The Google Drive API v3 endpoint reference in the google-drive plugin of the anthropics/claude-tag-plugins repository describes the feed as a cursor-based log of every modification visible to the user. It calls the feed "the right way to sync incrementally instead of re-listing." A cursor here is a token that marks your position in the log. Each run asks for what changed since that token, so it does not need to call `GET /files` across the whole drive again. The feed's scope is the user's own view: it records the modifications that the user can see.